The Noteplan MCP server, a Claude marketplace plugin for the NotePlan app on macOS, handles both the content of notes and their arrangement. Its marketplace listing says that it can read, create and edit notes and tasks in NotePlan. The same listing adds that it can organize three kinds of structure in the app: folders, spaces and tags.